**An outdated Claude Code paired with a newer model**

If your Claude Code version predates the minimum for the model you picked, it sends a thinking configuration that the model has stopped accepting, and the request fails. Running `claude update` and restarting is the fix. Users who can't upgrade can open `/model` and fall back to Sonnet 4.6 or Opus 4.6. You can recognize the situation by its message: `API Error: 400 ... "thinking.type.enabled" is not supported for this model. Use "thinking.type.adaptive" and "output_config.effort" to control thinking behavior.`